**Q: How is per-rule usage counted in openshell-policy?**

From allowed OCSF records of two kinds, Network Activity (4001) and HTTP Activity (4002), grouped by `firewall_rule.name`. OCSF is the event format in which OpenShell sandbox supervisors report their decisions, and the openshell-policy reference in anthropics/claude-quickstarts uses these counts to decide what `promote` keeps and `shrink` removes. A rule with no `protocol: rest` produces two lines. The connection is logged under the rule's name and counts as use. The request appears on a second line that carries no rule name, and that line is dropped.